**Can I drop the enrollment link step from my integration plan?**

*I'm scoping our Claude API user profile work, and the Verification Portal piece looks like a sprint I might not need.*

You can leave it out in two situations. The first is that no end customer of yours needs an Anthropic program, such as the Cyber Verification Program, through your platform. The second is that creating enrollment links hasn't been enabled for your organization.

An enrollment link lets an end customer connect their user profile to their own Anthropic organization in the Verification Portal, so that programs they're approved for can apply to the requests you send for them. Build the step when a customer needs that and the feature is enabled for you.